Claude, Claude Code, and Claude Cowork each receive a one-line account of their effect in Anthropic's guide "Claude for the financial industry." Anthropic says Claude has changed how teams get answers and Claude Code has transformed how engineers build software. It says Claude Cowork has brought that same execution power to analysts and operators whose work revolves around documents and data.